**NXF_SINGULARITY_CACHEDIR**

`NXF_SINGULARITY_CACHEDIR` is the environment variable that the installation guide of the nextflow-development skill, in Anthropic's bio-research plugin, uses to configure the Singularity cache for Nextflow. The guide sets it to `$HOME/.singularity/cache`, creates that directory, and appends the export line to `~/.bashrc`, the bash configuration file.

```bash
export NXF_SINGULARITY_CACHEDIR="$HOME/.singularity/cache"
mkdir -p $NXF_SINGULARITY_CACHEDIR
echo 'export NXF_SINGULARITY_CACHEDIR="$HOME/.singularity/cache"' >> ~/.bashrc
```